**Q: I'm new to this. We call Claude through Amazon Bedrock, and another team uses the Google managed option on Google Cloud. Where do I look up what happens to our data? Anthropic's ZDR docs?**

Look at the cloud providers' policies. On Amazon Bedrock and on Claude Models on Google Cloud (Google managed), the cloud provider is the data processor, not Anthropic. The controls that correspond to Anthropic's zero data retention (ZDR) and HIPAA readiness arrangements are therefore described in each platform's own data retention and compliance policies.

Anthropic acts as data processor on a different group of platforms: the Claude API, Claude Platform on AWS, Claude Models on Google Cloud (Anthropic managed), and Claude in Microsoft Foundry. Neither of your two setups is in that group.